**Why an untrusted request body is risky with `ant`**

Whoever writes the JSON or YAML body fed to the `ant` CLI on standard input can cause local files to be sent in a Claude API request. Any file readable by the person running the command is within reach, so the body's origin deserves the same level of trust as commands that person types directly. The mechanism behind this is file reference expansion: a value like `@./notes.txt` makes the CLI read that file and transmit what it contains.